**What counts as Yellow in the product-management plugin's Green/Yellow/Red scheme?**

In the stakeholder-update skill of Anthropic's product-management plugin, Yellow is the At Risk status, sitting between Green (On Track) and Red (Off Track). It applies when progress is slower than planned or a risk has materialized. Mitigation is already underway, but nobody yet knows whether it will work, and commitments may be missed unless someone intervenes or the scope is adjusted.

The skill asks people to use Yellow proactively, and its reason is practical: "the earlier you flag risk, the more options you have."